**Refund went out while the manager's sign-off was still pending** Our support agent on `claude-opus-5-5` has `request_signoff`, answered with `status: "running"`, and `issue_refund`. We expected the running call to block the refund. Why didn't it?

A running call blocks nothing. Async tools on the Messages API exist so that Claude keeps working while a slow call runs, on Claude Opus 5.5 as on the other supporting models (Claude Opus 4.8 and newer). It can therefore call a risky tool, such as a payment or a deploy, before an approval or a check has passed.

Put the gate in your application. Have the code behind `issue_refund` look up whether the sign-off passed, and refuse to act if it hasn't. Claude's reading of a tool result shouldn't be what enforces the order.